The Fathom plugin for Claude, which gives access to a user's meeting summaries, transcripts and action items, provides seven tools. Its listing in the Claude marketplace names them in this order:

- `get_identity`
- `list_teams`
- `list_meetings`
- `get_meeting_summary`
- `get_meeting_transcript`
- `find_person`
- `search_meetings`

Four of the seven tool names refer to meetings directly.